Use-case-triage, a skill in the privacy-legal plugin of Anthropic's claude-for-legal repository, gives Claude a list of common privacy policy conflicts to catch. One arises when the policy says "we collect X, Y, Z" and the activity collects W, a category the policy does not list. The skill's remedy is to update the policy before launch or stop collecting W. Another arises when the policy states retention limits and the activity keeps data longer than those limits allow.